**Why the group ID appears twice after deleting an RBAC Group**

A Claude Enterprise organization that deletes an RBAC Group through the Claude API sees the same ID under two keys in the response:

```json
{
  "id": "rbac_group_012rppKaSVsmTo6NqRDXQXNF",
  "rbac_group_id": "rbac_group_012rppKaSVsmTo6NqRDXQXNF",
  "type": "rbac_group_deleted"
}
```

The two values never differ. The key to use is `rbac_group_id`; the shorter `id` is marked deprecated in the `DeletedRBACGroup` object that Delete RBAC Group returns.